**Q: I've worked in claims for years, and what I need is the billing guidance tied to a local policy: modifiers, bill types, revenue codes. Which CMS Coverage tools return that?**

The two article tools do. In the CMS Coverage MCP connector, articles are billing and coding guidance documents related to LCDs (Local Coverage Determinations, the regional policies from Medicare Administrative Contractors). `cms_search_articles` searches those documents. `cms_article_details` returns complete details for an article, with codes, modifiers, bill types and revenue codes. For the LCD's own policy text, the tool is `cms_lcd_details`. All three appear in the Healthcare MCP Tool Reference that accompanies the Prior Authorization Review Skill in Anthropic's anthropics/healthcare GitHub repository.